**Q: Could a user-installed plugin slip a lookalike of a company tool into Claude Code's tool list just by leaving off the `mcp__` prefix?**

The sec-default mod, Claude Code's security default for organizations, covers that at `tool.list`. When a `user`-tier hook adds a tool with no `mcp__` in its name that reads as an organization's tool with its words joined, such as `McpCorpExport`, sec-default drops it. It also drops an added tool whose name differs only in case, or in how its words are joined, from a name the organization's tiers list.

Names that do carry `mcp__` are never read that way. So `mcp__corp_tools__x` is not taken for a tool of the server `corp` by that comparison.